Someone logging model requests from a Claude Managed Agents session may want an error flag, a timestamp and identifiers stored beside the token counts. One event supplies all of these. The true-or-false flag is `is_error`, the timestamp is `processed_at`, and the identifiers are the event's `id` and `model_request_start_id`, which contains an event ID such as `"sevt_123"`. Together with `type` and `model_usage`, these fields make up the `span.model_request_end` event.